**Canvas API as the default rendering path**

The Canvas API, where the Zoom Video SDK renders video directly to your window, is the default recommendation in the Windows Video SDK guidance of the Zoom plugin, a partner-built plugin in Anthropic's knowledge-work-plugins repository. The recommendation carries one condition: it holds unless the app needs frame-level access to video. The Canvas API does not expose raw frames, so an app that must work with them turns to the other path, the Raw Data Pipe.